Most of a developer's day in Claude Code goes to routine work such as building features, fixing bugs, writing tests and documentation, and reviewing code. These jobs are neither the high-stakes changes suited to Opus nor the quick mechanical edits suited to Haiku. The model recommended for them, and the recommended default in Claude Code overall, is Sonnet, which can be chosen with the `/model` command.